**skill-creator (anthropics/financial-services)**

`skill-creator` is a skill in the financial-analysis vertical plugin of Anthropic's anthropics/financial-services GitHub repository. Its frontmatter calls it a guide for creating effective skills, to be used when someone wants to build a new skill or update an existing one that extends Claude's capabilities with specialized knowledge, workflows, or tool integrations.

```yaml
name: skill-creator
description: Guide for creating effective skills. This skill should be used when users want to create a new skill (or update an existing skill) that extends Claude's capabilities with specialized knowledge, workflows, or tool integrations.
```